**Questions and answers on exports, status and hidden processes in the tres-cost-basis skill**

These answers describe the tres-cost-basis skill, which the TRES Finance plugin for Claude Code uses for cost basis work.

*How does the skill learn which reports TRES Finance can export?*
It runs the `availableReportTypes` query, whose fields are `name`, `exportType`, `entitiesType` and `llmDescription`.

*Which operation starts an export?*
The `organizationBalance` query does, called with `exportName`, `exportFormat`, `currency` and `outputFormat`. An example value for the last parameter is `"XLSX"`.

*Why is the download link not shown right away?*
While a report's status is `IN_PROGRESS`, its file is not yet in S3 and the link answers with a NoSuchKey error. The skill therefore tells Claude to poll the `report` query, ordered by `"-created_at"`, at intervals of about 10 seconds and to present `downloadUrl` only after `status` becomes `"DONE"`.

*Does `IN_PROGRESS` matter for calculations too?*
Yes, though it refers to a different process. Before triggering a cost basis recalculation, Claude is instructed to check the calculation's current status and, if it is `IN_PROGRESS`, to tell the user that it is still running.

*Can the skill start a per-wallet reallocation?*
No. According to the skill, this two-phase process (unified inventory, then a per-wallet split) runs internally in the backend, is triggered by org settings, and is not directly callable via API.

*Can it show the loan queue for short positions?*
It cannot. Short position tracking is set up in org settings and computed automatically, and TRES provides no direct API to view or change the loan queue.